**Q: I use Claude every day but I've never really learned how to work with AI properly. Does Anthropic have something structured for that?**

Yes. Look at the "Collaborating with AI" collection on Claude Academy. Its subject is the AI Fluency framework, a way of collaborating with AI safely and effectively. The framework has four parts, known as the 4 Ds: Delegation, Description, Discernment, and Diligence.

The collection's "Start here" group holds three resources: "AI Fluency: Framework and foundations", a tutorial called "The 4 Ds of AI Fluency — Behavioral Indicators", and "Writing an AI diligence statement". A separate group of Anthropic Education Reports covers research on how people use Claude and check its work. You can find the collection at academy.claude.com/collections/collaborating-with-ai.